Picture an app on Claude Opus 4.5 that uploads screenshots through the Messages API, tracks what each request costs and works with coordinates. When that app switches to `claude-opus-5-6`, both the cost numbers and the coordinates should be verified again. The same recheck is due for apps leaving Claude Opus 4.6 or Claude Opus 4.1, and what triggers it in each case is that the requests to Claude Opus 5.6 send images.